On his Windows laptop, Diego watched Claude Code refuse to run a test command from his project's original folder. The session had been started with `--worktree`, so it was isolated in a git worktree, a separate working directory with its own branch.

The refusal came from the command working-directory check. In an isolated session, Claude Code blocks a Bash, PowerShell or Monitor command when its working directory resolves to the main checkout. It also blocks the command when it cannot verify that the working directory stays outside the main checkout, so an uncertain location is treated as a refusal rather than allowed through.

Diego mostly uses PowerShell, and for PowerShell commands this is the only check Claude Code applies. The separate check for git being redirected into the main checkout covers Bash and Monitor commands only. Running the tests from inside the worktree avoids the block.